`end_turn` marks a response that Claude completed naturally, which makes it ready to use. No other `stop_reason` in the Claude Messages API occurs as often. This Python SDK example prints the text blocks of such a response:

```python
client = anthropic.Anthropic()

response = client.messages.create(
    model="claude-opus-5-6",
    max_tokens=1024,
    messages=[{"role": "user", "content": "Name three rivers in Europe."}],
)
if response.stop_reason == "end_turn":
    for block in response.content:
        if block.type == "text":
            print(block.text)
```

An application that uses async tools should note that a tool call may still be running at this point, and this code doesn't wait for it.